A mobile developer's test suite takes about four minutes. When Claude Code runs it, the command is cut off at two minutes, so he has been splitting the tests into small batches.

He can instead change `BASH_DEFAULT_TIMEOUT_MS`, the default timeout in milliseconds for a foreground Bash or PowerShell tool command. Its default is 120000, or 2 minutes. Five minutes in `~/.claude/settings.json` looks like this:

```json
{
  "env": {
    "BASH_DEFAULT_TIMEOUT_MS": "300000"
  }
}
```

Very large values reach beyond foreground commands. Unattended sessions have a default time limit for background commands, 30 minutes, and a `BASH_DEFAULT_TIMEOUT_MS` value above that limit replaces it in those sessions. The background time limit requires Claude Code v2.1.285 or later. His five-minute setting is below it, so background commands keep their default.